**Q: I've reviewed plenty of legal memos smothered in caveats. What writing style does Anthropic's FTO triage skill ask for?**

The `/ip-legal:fto-triage` skill in the claude-for-legal ip-legal plugin prescribes a technically precise, element-by-element tone for its freedom-to-operate (FTO) triage memo. Every flag has to be specific to a claim element or a known patent.

Hedging prose is kept out of the body. The skill's reasoning is that "the guardrails at the top and bottom do the scope work, and the analysis does the analysis." The stated goal is that the reader leaves knowing three things: what the triage looked at, what it didn't, and what the next step is.